A site reliability engineer named Ingrid has twenty-five commands in her Claude Code plugin and wants subfolders inside `commands/` for continuous integration, deployment and management. She assumes that Claude Code will search the subfolders by itself.

It will not. The component-patterns reference in the plugin-structure skill of Anthropic's plugin-dev plugin calls this nested layout a hierarchical structure and notes that Claude Code doesn't support nested command discovery automatically. Each subdirectory must be listed as a custom path in the `plugin.json` manifest:

```json
{
  "commands": [
    "./commands/ci",
    "./commands/deployment",
    "./commands/management"
  ]
}
```

In the reference's example, `commands/ci` holds `build.md`, `test.md` and `lint.md`. The layout is recommended for plugins with 20+ commands, multi-level categorization or complex workflows, and its listed advantages are maximum organization, clear boundaries and a scalable structure. Ingrid's command count qualifies, provided that she adds the paths.